To authenticate an iOS or macOS app to the Claude API with App Attest, a Swift developer has to be working with the OS 27 betas and should allow for API changes. Both constraints come from the beta status of the library that provides this on-device authentication. That library is the Claude for Foundation Models Swift package, published at github.com/anthropics/ClaudeForFoundationModels.